**I assumed the cheap Haiku model would know less recent stuff than Claude Sonnet 5. Isn't that how it goes?**

Not in this case. Claude Haiku 5.5 has a reliable knowledge cutoff of June 2026, five months later than Claude Sonnet 5's January 2026. The term means the date through which a model's knowledge is most extensive and reliable.

Every model in the current lineup is ahead of Claude Sonnet 5 on this measure:

- **June 2026:** Claude Fable 5.2 and Claude Haiku 5.5
- **October 2026:** Claude Opus 5.6 and Claude Sonnet 5.6

Price doesn't predict the order, either: Claude Fable 5.2 has the highest base price of the four, yet its cutoff is earlier than that of Claude Sonnet 5.6.